`query()`, `startup()` and `prewarm()` in the Claude Agent SDK for TypeScript became stricter about their options in version 0.3.327. From that release, the three functions refused any option that can't be sent to Claude Code. An agent definition with a circular field or a BigInt field was the example given. The release marked this as a breaking change, so an app that passed such values on an earlier version needs attention when it upgrades. The refusal names the option at fault, and the remedy is to fix that option.